Austin Lau, a growth marketer at Anthropic, assumed for most of his career that certain tasks were out of his reach. Anthropic's January 26, 2026 article on its Growth Marketing team gives two examples. If Lau needed a tracking pixel installed, he would have to ask an engineer to install it. If he needed a custom workflow built, he would have to file a ticket with support. The article tells this as background to the ad workflows he went on to build with Claude Code.